An operations analyst is mapping how an inquiry becomes a price and needs to know what has to exist upstream. In the Claude for Manufacturing plugin, the quote-build skill takes several inputs from sibling skills:

- The intake form comes from `customer-inquiry-intake`.
- The consolidated dataset, including `routings` and `operation_actuals`, comes from `data-consolidate`.
- The geometry estimate for each line comes from step 7 of `rfq-to-quote`, or the estimator types it.
- An awarded supplier bid for an outside process, with its selection record, comes from `supplier-quote-request`, when this quote started the sourcing event.

Each of these inputs has a contract file in the plugin's `shared/contracts` folder: `intake-form.md`, `consolidated-dataset.md`, `geometry-estimate.md` and `supplier-bid.md`. Those files give the form of each input, so the analyst can use them to document every handoff on her map.